**Q: My app drives Claude Code with `claude -p`. One of our hooks defers a tool call, and I don't want that call to run when the session gets resumed. Is there a switch?**

There is: `CLAUDE_CODE_DISABLE_DEFERRED_TOOL_RESUME`. Claude Code 2.1.328 (November 19, 2026) added this variable so that a host, such as your app, can stop a resumed session from running a tool call that a hook deferred.

It covers both ways of picking a session back up with `claude -p`: `--resume` and `--continue`. Since the variable arrived in 2.1.328, confirm with `claude --version` that the machines running your app have that version or a later one.